A legal operations analyst opens a renewal record for an analytics subscription and finds no yearly amount and no internal owner. The contract never stated either one. The gaps are intended behavior under the saas-msa-review skill in the commercial-legal plugin of Anthropic's claude-for-legal repository. When Claude hands a SaaS agreement to the renewal-tracker skill's register, the skill tells it to leave out any field that it cannot determine from the contract or context, and to note which fields were missing so that a human can fill them in. Three fields are named as especially likely to need human input: `clm_id` (an ID, if available), `annual_value` (an integer, if stated) and `business_owner` (an email, if known). The analyst works from the note and supplies the missing values.